**Q: I'm building a support matrix for system messages sent mid-conversation. Do Google-managed Claude on Google Cloud and Anthropic-hosted Foundry need separate rows?**

One row covers both. Claude Models on Google Cloud (Google managed) and Microsoft Foundry (hosted on Anthropic) share the same 13 models for mid-conversation system messages: Claude Fable 5.2, Claude Mythos 5.2, Claude Fable 5.1, Claude Mythos 5.1, Claude Fable 5, Claude Mythos 5, Claude Opus 5.6, Claude Opus 5.5, Claude Opus 5, Claude Opus 4.8, Claude Sonnet 5.6, Claude Sonnet 5.5 and Claude Haiku 5.5. In the API column, enter the Messages API alone, where a `role: "system"` entry is appended to `messages`. Managed Agents isn't listed for either. The Anthropic-managed Google Cloud offering and Azure-hosted Foundry differ and need their own rows.